Code written for Claude Opus 5 may disable thinking, force a tool call with `tool_choice`, reuse thinking blocks in another conversation or model, or drive computer use without the `computer_toolset_20260801` toolset. Each of those habits meets a breaking change in Claude Opus 5.5 on the Claude API. There, forced `tool_choice` gets a 400, that toolset is required, thinking blocks are bound to their model and conversation, and thinking stays on, adjustable only through effort, whose default is `medium`.